**Which page covers API changes for Claude Fable 5.2, and is it the same one as for Claude Fable 5?**

They are two separate pages on platform.claude.com. For Claude Fable 5.2 and Claude Mythos 5.2, the "What's New in Claude Fable 5.2" page documents capabilities, API changes and availability:

```
https://platform.claude.com/docs/en/models/fable-5-2/whats-new-fable-5-2.md
```

For Claude Fable 5 and Claude Mythos 5, the "Introducing Claude Fable 5" page documents capabilities, API changes and availability stages:

```
https://platform.claude.com/docs/en/about-claude/models/introducing-claude-fable-5.md
```

Each page covers the Mythos model of the same version, although only Fable appears in the title. The paths differ too: the 5.2 page sits under `/models/fable-5-2/`, and the version 5 page under `/about-claude/models/`.